"Who actually said this?" A product director at a medical supplies company asks that question whenever a colleague brings her a market claim. Before her team adopts a research aid inside Claude, she wants to know where its answers would come from.

The GLG plugin's Claude marketplace listing speaks to her question. It claims that every response is grounded in named, verified experts from moderated GLG-hosted conversations. That claim has three parts: the experts are identified by name, they are verified, and the conversations they took part in were hosted by GLG and moderated. The listing says this grounding gives users "the primary intelligence you need to make faster, more confident decisions." These statements are the listing's own claims about the plugin, and the director can read them at claude.com/marketplace/plugins/glg before choosing "Add to Claude".